An engineer at a survey company has given Claude a way to enlarge parts of site drawings, but his description of it reads only "crops an image." He wants wording that says when the tool is worth calling and what comes back.

With `@beta_tool` in the Anthropic Python SDK, the schema is built from the signature and docstring, so the docstring is where that wording belongs. The Claude Cookbook's zoom tool covers the trigger (text, numbers, lines, or details too small to read confidently), the result (a crop from the full-resolution original, scaled up to fill the image budget, meaning the largest size within the image limits), and the option of zooming again.

```python
@beta_tool
def zoom(x1: int, y1: int, x2: int, y2: int, image_index: int = 0) -> list:
    """Zoom into a rectangular region of an image to see it magnified.

    Use this whenever text, numbers, lines, or details are too small to read
    confidently in the full view. The region is cropped from the image's
    full-resolution original and scaled up to fill the image budget, so
    small elements become much easier to read. Coordinates are absolute
    pixels in the image as you see it, origin at the top-left corner.
    Zoom again on the result for even finer detail.
    """
```